A file called `-delete`, matched by a glob, could have been taken by `find` as an action while a command was being measured. An earlier `cd` on the line was also overlooked, which meant measuring the wrong folder. An independent pre-release review found both faults, and both were fixed: relative paths are now prefixed with `./` for `find`, and `cd` and `git -C` are followed. A smaller fix moved sizes to `du -k`, which runs on macOS and Linux alike. The reviewed code was Blast Radius, the Claude Code mod that holds risky shell commands.